On Claude Fable 5.2, keep-alive requests that refresh the 5-minute prompt cache cost about 4.5% to 19% less than the 1-hour cache in Anthropic's tests, both with 10% of turns paused and with a 6-minute pause ahead of every turn. The 1-hour cache came out ahead only at a 45-minute pause before every turn, by about $0.12 USD on a session of 5 bug reports. The rule for Claude Fable 5.1 and Fable 5.2: keep the 5-minute cache warm for pauses of minutes, and buy 1 hour when pauses near an hour and few exceed it.